A 400 error from a call that lists a Claude workspace's rate limits can come from a non-boolean value in the flag that asks for inherited limits. The fix is to send `true` or `false`, or to omit the flag entirely, since it is optional and defaults to `false`, which lists overrides only. The flag in question is `include_inherited`, a query parameter on the Rate Limits API endpoint `/v1/organizations/workspaces/{workspace_id}/rate_limits`, which is called with Admin API credentials.